`claude mcp add-from-claude-desktop` is a Claude Code command that was added in version 0.2.36 on April 2, 2025. It imported MCP (Model Context Protocol) servers from the Claude Desktop app into Claude Code. That version also added `claude mcp add-json <n> <json>`, a separate command for adding servers as JSON strings.

```
claude mcp add-from-claude-desktop
```